**Restricting Claude Desktop login to chosen organizations**

To make Claude Desktop reject any account outside chosen organizations, a Team or Enterprise administrator lists the organization UUIDs in a policy. Giving one UUID as a string has the added effect of pre-selecting that organization at login. Giving several accepts all of them and pre-selects none. The key is `forceLoginOrgUUID`, null by default. For several organizations, the JSON array is saved as one string value, as in this macOS configuration profile entry:

```xml
<key>forceLoginOrgUUID</key>
<string>["<uuid-1>","<uuid-2>"]</string>
```